Four situations get singled out when the claude-for-legal litigation-legal plugin reports on legal holds across a portfolio. Two concern timing: a hold is overdue when `next_refresh < today`, and a refresh counts as upcoming when it falls within 30 days. Two concern a mismatch between matter and hold: an active matter may have no hold issued, with high and critical risk listed first, or a closed matter may still have an active hold, marked "consider release". All four appear under the "Attention" heading of the `/legal-hold --status` report.